The dcf-model skill, titled "DCF Model Builder", belongs to the model-builder agent plugin in Anthropic's anthropics/financial-services GitHub repository. It creates Discounted Cash Flow (DCF) models for equity valuation following investment banking standards. The skill retrieves financial data from SEC filings and analyst reports, builds cash flow projections with WACC (weighted average cost of capital) calculations, and performs sensitivity analysis. Its output is an Excel model with an executive summary, and the sensitivity analysis sits at the bottom of the DCF sheet.